A network engineer opens a dashboard screenshot with nine coloured lines and a key in the corner. He cannot tell which line is the problem without looking back and forth.

For charts that Claude draws under Anthropic's claude-tag-oncall plugin, the charts reference (`references/charts.md`) restricts colour. Grey is for normal, and colour appears only on problems. Each kind of problem gets one distinct hue, never shades of one hue, and a chart uses at most three hues. A chart showing two kinds of problem would have two clearly different hues against grey.

Labelling follows a matching rule: series are labelled at their line ends, not in a legend. An on-chart legend appears only where a particular chart spec calls for one. The overview of the time chart, which shows where one subject's wall-clock time went, is an example of a spec that does.